**A colleague told me to flip on the Web Search toggle so Claude can look up competitor reviews, but I can't find any toggle. Am I missing something?**

That depends on which version of Claude you have. In the new Claude experience, the web search toggle doesn't exist, and Claude searches the web on its own when a search helps. If that is your version, there is nothing to switch on.

Otherwise, your colleague's advice holds: Web Search has to be turned on for Claude to research competitor websites and reviews. In either case, when you are building sales battlecards (per-competitor reference sheets for reps), you can state in the prompt what to look for, such as competitor websites, G2 reviews and recent positioning.